**My agent has to clone from GitLab and reach `ghcr.io`. Is there one switch for both in a locked-down sandbox?**

Yes: `allow_package_managers`, set to `true` in a Claude Managed Agents (beta) cloud environment with `limited` networking. For code hosting it opens `gitlab.com`, `bitbucket.org`, `github.com`, `api.github.com`, `codeload.github.com`, `raw.githubusercontent.com`, `objects.githubusercontent.com` and `release-assets.githubusercontent.com`. For containers it opens `ghcr.io`, `registry-1.docker.io`, `auth.docker.io`, `production.cloudflare.docker.com` and `download.docker.com`. Anthropic maintains this list and can change it. Access is granted per host, so it isn't read-only: the sandbox can upload to these hosts too, for instance with `git push`, and a prompt injection in untrusted input could use that to copy files out.